**`/v1/messages/count_tokens`: cheapest break finder, with one limit**

`/v1/messages/count_tokens` costs nothing and samples nothing, so in `error` mode it is the cheapest way to locate the first preserved-thinking break in captured Claude API conversations. A break is a history edit that invalidates replayed thinking blocks on models such as Claude Sonnet 5.5 and Claude Mythos 5.1. The endpoint tells you whether anything is broken and where. It cannot say how many blocks are affected, because it returns no `input_transformations`, the per-block report of drops. The Python probe runs this pass:

```text
python3 shared/preserved-thinking-migration/drop_block_probe.py captures/ --yes --count-tokens --mode error
```